**What must be ready before customers relink to a repaired app**

Customers of a Linked billing (beta) app, unlinked after its operator was archived, relink with their existing user profiles, and their new connection IDs and OAuth tokens supersede the stored ones. Before that, the back end must authenticate as a new service account that has its own federation rule and belongs to the app's default workspace, and a few minutes must pass. The account is assigned on the **Client authentication** tab: click **Change** under **Operator service account**, pick the account, and confirm with **Change service account**.